**Q: Could someone give me the field-by-field mapping from the deprecated Claude MCP connector settings to the new ones? I'm scripting the conversion.**

Three fields from `mcp-client-2025-04-04` are deprecated, and each has a successor in the current beta format of the Messages API's MCP connector:

- `tool_configuration` (object): use an MCPToolset, an object with `"type": "mcp_toolset"` in the `tools` array.
- `tool_configuration.enabled` (boolean): use `default_config.enabled` in the MCPToolset, so `false` becomes `default_config.enabled: false`.
- `tool_configuration.allowed_tools` (array): use the allowlist pattern, which sets `default_config.enabled` to `false` and enables each listed tool in `configs`.

Have the script treat `allowed_tools` as a special case, because the default becomes `false` even where the old `enabled` was `true`. The migration target is the `mcp-client-2025-11-20` header.